**Does counting tokens kick off a compaction?**

*My conversation is near its compaction trigger. If I send it to the token counting endpoint, will that summarize it as a side effect?*

No. The Claude API's token counting endpoint, `/v1/messages/count_tokens`, never starts a new compaction. This concerns threshold compaction, the beta feature (header `compact-2026-01-12`) in which the Messages API summarizes older context once input tokens reach a trigger and returns the summary in a `compaction` block. The counting endpoint does apply any `compaction` blocks that are already in the prompt you send it. The number you get back is therefore the effective size of the conversation after earlier compactions, which makes the endpoint the right tool for checking how much context remains in play.